Managing drafts, organizing workspaces and tags, and running actions in the macOS Drafts app can all be done programmatically by an AI assistant. The plugin that provides these abilities is Drafts, a Model Context Protocol (MCP) server in the Claude marketplace. It works with the app through AppleScript and exposes 19 tools, each with a name that begins with `drafts_`.